# What the Claude apps gateway keeps in Postgres

Replicas of the Claude apps gateway are stateless, and the gateway's state lives in PostgreSQL. Nobody creates the schema by hand. The gateway's boot-time migrations create every data table along with a `_migrations` table, and migrations run again on each upgrade. For that reason the gateway's database role must be able to create and alter tables, and aiming it at a dedicated database or schema limits how far those rights reach.

The data tables fall into four groups.

**Short-lived data.** `kv` stores device grants, which have a 10-minute time to live (TTL), and rate-limit counters. Every row carries its own TTL.

**Spend counters.** `spend` records period-to-date spend in cents for each principal, meaning each identity the gateway tracks. From gateway v2.1.316, `pooled_spend` records each group's monthly spend against its pooled budget, also in cents. Both follow `admin.spend_retention_months`, which defaults to 13.

**Limits and audit.** `spend_limits` contains the configured spend caps and pooled budgets, and its rows remain until they are deleted via the API. `admin_audit` is the trail of Admin API mutations, kept for `admin.audit_retention_days`, 365 by default.

**Identity.** Two tables contain personally identifiable information (PII). `principal_emails` holds each principal's last-seen email, display name, and identity provider (IdP) groups. From gateway v2.1.317, `principal_groups` holds the IdP groups found in each principal's tokens, by UTC day. One setting, `admin.identity_retention_days` (default 90), governs both, but the count starts at last activity for `principal_emails` and at the row's day for `principal_groups`.

Cleanup runs on two schedules. A loop every 30 seconds expires `kv` rows that are past their TTL, and an hourly sweep enforces the retention windows on the spend tables.